# Reading the gaps in a remote session transcript

Something absent from a transcript is easy to misread. The Compliance API's remote session messages endpoint, which Claude Enterprise organizations use to read cloud sessions, has several kinds of absence, and each means something different.

**Content that is never included.** The transcript carries user prompts, assistant responses, and tool calls and results. Thinking blocks and images are excluded. The transcript also lacks some messages that Claude received, and some of its `user` messages did not come from a person.

**A gap that is flagged.** When a message's content cannot be returned at all, as when it exceeds size bounds, the message appears with `content_unavailable` set to `true`.

**A null sender.** `sent_by_user_id` is populated only for user messages on agent-owned sessions, and only when a sender is attributable. Assistant messages always show `null`, as does every other case.

**A reference without its text.** In some organizations, Claude can send long text to a connector through a file. The `tool_use` block's `input` then holds `sha256:<hash>:<path>`, and the result ends with a matching entry that begins `[Text from file sha256:<hash>:<path>]`. That entry can be missing after a denied call, after the user stopped Claude while it was running, when the text was edited before sending, or when the session ran on a self-hosted runner pool. File uploads and attachments use the same kind of reference and get no entry.

**A preview without the saved text.** A connector result saved to a file leaves its path and a short preview in the `tool_result`, followed by one or more `[Text from file <path>]` entries. Those can be missing too, for example when the result was too long to show in the conversation. When present, saved text comes with no hash for verification.